Claude can do more in Claude Cowork when it operates directly with the systems a team already uses, and the person setting it up decides what permissions and access it receives. Access is set up tool by tool, so using three tools means three separate additions. Each of those additions is a connector.